**What does Claude do if my MCP server's `401` has no `resource_metadata` pointer?**

It tries to infer where the protected resource metadata lives by probing your remote MCP server's origin, in this order:

1. `/.well-known/oauth-protected-resource/<your-mcp-path>`
2. `/.well-known/oauth-protected-resource`

Regard this probing as a fallback, because it succeeds only when your platform serves `/.well-known/*` paths. If the pointer is missing and both paths return `404`, Claude has no metadata to read, never learns where your authorization server is, and the connection fails with "Couldn't reach the MCP server." Answering unauthenticated requests with a `401` whose `WWW-Authenticate` header includes `resource_metadata` avoids relying on these probes.